A remote MCP server is the configuration Anthropic recommends to developers building on the Model Context Protocol (MCP) who want maximum reach. In its April 22, 2026 article on building MCP integrations, Anthropic says a remote server is the only configuration that runs across web, mobile and cloud-hosted agents. It is also what every major client is optimized to consume, so it gives a system distribution and lets agents use it wherever they run.